**A shared allowance of 300 requests per minute**

A script that pages through Plugins draws on the same per-minute allowance as every other `GET` or validation request made to the Plugins API. That allowance is 300 requests per minute, counted for the organization in which the key was created. When a key has no organization of its own, the count goes to the parent organization. This is the rate limit on the Claude API's List Plugins endpoint, `GET /v1/organizations/plugins`, which only Claude Enterprise organizations without HIPAA readiness enabled can call.